Month after month, the same handful of objects sits under `media/` in the Amazon S3 bucket that a florist-delivery app connected to Claude. The developer expected them to have been swept up by now and asks where they came from.

In customer-owned storage for Enterprise Frontier Safeguards (EFS), in beta on Claude Platform, a write that is interrupted or repeated can leave objects under `media/` that Anthropic no longer tracks. They remain encrypted.

A cleanup runs monthly and looks for these untracked objects, but it may leave them where they are, and no lifecycle rule in the setup files removes them. Their survival past several cleanups is therefore possible. While a workspace uses the bucket, the developer should not touch them. If keeping them isn't an option, the Anthropic account team is the contact, except when the storage destination is being deleted.